**A rule keyed on a `.pdf` name can be fooled (Inference hooks file checks, beta)**

Allowing an upload because its name ends in `.pdf` relies on text the caller chose and that Anthropic may have cleaned or shortened. Rules on the reported type or size share the weakness, since a caller can influence both. An AI security server for a Claude Enterprise organization should therefore treat `file_name`, `media_type`, and `size_bytes` in a file frame as values that need not match the file. Logging calls for care too: personal data can appear in `actor`, `content`, and `file_name`, which should not be written to general-purpose logs.